# Conversation: two admins plan a Claude Platform IP allowlist

Priya and Tomás administer a Claude Platform organization and are about to enable IP allowlisting, a beta feature that accepts covered requests only from listed IP ranges.

**Tomás:** I sometimes fix things from home. My admin role gets me past the list, right?

**Priya:** No. From a disallowed address you'd get the page everyone gets, "Your current network can't access this organization". The list restricts the Claude Console UI for admins as well.

**Tomás:** Then a typo in a range could lock us both out.

**Priya:** There's an optional way back in for admins. It opens the allowlist settings only, so you could repair the list from home but do nothing else.

**Tomás:** What about my automation? It talks to the Admin API and the Compliance API.

**Priya:** Both are covered when the key covers only this organization. Claude Enterprise allowlists treat those two APIs under that same condition.

**Tomás:** Our analytics group reaches Claude through cloud providers. Are they protected?

**Priya:** Not by this. It doesn't apply to Claude in Microsoft Foundry, Claude Models on Google Cloud, Claude Platform on AWS, or Claude in Amazon Bedrock.

**Tomás:** And once it's on, can we leave our old keys alone?

**Priya:** I wouldn't. The list decides where a key is accepted and says nothing about how long. We're safer if we also set a short key expiration, or move to Workload Identity Federation, which relies on short-lived tokens instead of keys.